**`anthropic_beta_agent` and MCP toolsets in Terraform**

The `anthropic_beta_agent` resource of the Terraform provider accepts a Model Context Protocol (MCP) toolset in its `tools` argument. For Claude Managed Agents (beta), the toolset is written as a nested object under the key `mcp_toolset`, containing `mcp_server_name` and optionally `default_config` and `configs`. This example enables only `get_issue` on the `github` server:

```hcl
tools = [
  {
    mcp_toolset = {
      mcp_server_name = "github"
      default_config  = { enabled = false }
      configs = [
        { name = "get_issue", enabled = true },
      ]
    }
  },
]
```